A contractor hired by a coffee roaster has two days to let a wholesale-order email parser call the Claude API with its Okta identity. On the first morning she needs to tell the owner what access to give her and what she will build at Anthropic.

Workload Identity Federation takes three resources there: a federation issuer for the Okta custom authorization server, a service account, and a federation rule that matches the Okta token and targets that service account. She needs permission to create all three types in the Claude Console for the roaster's Anthropic organization.

The guided route is the Workload identity page at `platform.claude.com/keys/workload-identity`. She clicks **Connect workload**, selects **Custom OIDC**, and the wizard creates the issuer, service account and rule. Alternatively, she can send the same values to the Admin API.